To get one grand total of an organization's Claude token usage for a date range, send a request to the beta Usage and Cost Analytics API with no grouping and no time buckets. Since every row represents a combination of grouped dimensions, an ungrouped and unbucketed query collapses to a single row. The two parameters to omit are `group_by[]` and `time_bucket_width`, as in this Python SDK call:

```python
client = anthropic.Anthropic()

rows = client.beta.organization.analytics.usage.list(
    starting_at="2026-09-01T00:00:00Z",
    ending_at="2026-09-08T00:00:00Z",
)
```